A workshop facilitator wants her company's meeting app to split attendees into small groups and to offer AI summaries. The engineer on the project gets a controller for each feature but can't find the specific operations on it and suspects he has to go further down.

He does. Among the Zoom Meeting SDK's cross-platform controllers, the Zoom plugin's singleton hierarchy guide marks two in its reference table as having Level 3 helpers, which are objects one step below a controller that serve specialized sub-features. `IMeetingBOController`, from `GetMeetingBOController()`, covers breakout rooms. `IMeetingAICompanionController`, from `GetMeetingAICompanionController()`, covers AI Companion features.

For the small groups, the engineer navigates from the controller to a helper:

```cpp
IMeetingBOController* boCtrl = meetingService->GetMeetingBOController();
IBOCreator* creator = boCtrl->GetBOCreatorHelper();
```

Under the AI Companion controller, the guide lists `IMeetingAICompanionSmartSummaryHelper`, `IMeetingAICompanionQueryHelper` and the deprecated `IMeetingSmartSummaryHelper`.